**Worked example: a grades 6–8 World War I lesson**

Suppose a teacher asks for a lesson on World War I, naming a state and grade band 6–8 but offering no compelling question, the unit-level question that anchors several days of inquiry. The social studies guidance of the `k12-lesson-plan-creation` skill (anthropics/k12-teacher-skills) directs Claude through these steps.

**Draft the question.** It has to be contestable, resonant in civic or human terms, answerable through historical evidence, and pitched at the grade band. A factual lookup would fail. One of the skill's own 6–8 examples is "Was World War I inevitable?"

**Narrow it.** A full unit would hold 3–5 supporting questions, and this lesson investigates just one.

**Brief the teacher.** The plan gives 1–2 SWBATs ("students will be able to" goals), the specific prior knowledge assumed, 4–6 vocabulary terms defined at grade level and introduced when needed, and 2–3 anticipated challenges in the pattern what students do / why it happens / teacher move.

**Choose two real sources.** Each is cited with title, author, date and archive and gets one sentence of justification. A government document or pre-1929 text would be excerpted as a `source_card`. A political cartoon would not be reproduced; it would be named in Materials and in the phase that uses it. A final sentence describes the tension or contrast between the two.

**Sequence the period.** Background knowledge opens the lesson in short labeled chunks of a half page at most. Source work, discussion and the exit ticket follow. The 2–3 analysis questions ask students first to observe, then to source or contextualize, then to corroborate and connect to the supporting question. The phase minutes must add up exactly to the period.